Applying a suggested security fix takes one git command, pointed at a patch file inside the timestamped report directory:

```
git apply CLAUDE-SECURITY-<ts>/patches/F<n>.patch
```

Each finding has its own `F<n>.patch`, and next to it sits a short note describing the change and giving the way to apply it. An index is kept in the same place. All of this lives in the report's `patches/` folder, which is where the Claude Security plugin for Claude Code writes the output of its "Suggest patches" job.